`check-config` is a Makefile target that LEARNINGS.md proposes for Anthropic's archived riv2025-long-horizon-coding-agent-demo repository. It would validate all required variables before the sensitive targets `launch`, `update-runtime-env` and `reset` run. The same recommendation removes the account-specific defaults and puts an empty string or a sentinel such as `REQUIRED_OVERRIDE` in their place, so that `make` fails loudly when a value is not set. LEARNINGS.md offers this example pattern:

```makefile
AGENT_RUNTIME_ID ?= $(error Set AGENT_RUNTIME_ID in your environment or Makefile.local)
```